A startup sells automated bug fixes for open-source maintainers and runs Claude Opus 5.5. The team is tempted to make the model work as hard as possible on every ticket and wants to see what that costs.

The relevant control is the `effort` parameter, which governs thinking, tool calling, and self-verification. Anthropic measured Claude Opus 5.5 on a subset of the SWE-bench Pro coding benchmark:

| Effort | Tasks solved | Cost per task |
| --- | --- | --- |
| `low` | 87.4% | $0.11 USD |
| `medium` (default) | 92.8% | $0.21 USD |
| `high` | 95.3% | $0.29 USD |
| `xhigh` | 96.7% (a single run) | $0.74 USD |

Costs are per task, not per solved task, and the other rows each pool two runs. Going from `medium` to `high` added 2.5 points for $0.08. Going on to `xhigh` added 1.4 points for $0.45 more. The team should repeat the comparison on its own tickets before choosing.